**Worked example: answering `new_tab` correctly**

An application on `claude-sonnet-5` runs the Claude API's browser use tool (`browser_toolset_20260801`). One tab is open when a `new_tab` call arrives, and the browser opens a second tab successfully.

The first draft of the answer holds a text block, `Opened a new tab.`, next to the tab data. The API would reject it with `invalid_request_error`. Results for the toolset's member tools may generally mix `text`, `image` and `browser_state` blocks (no other type, and never two `browser_state` blocks), but the four tab-management members are stricter. For a successful `new_tab`, `switch_tab`, `close_tab` or `list_tabs`, the API writes Claude's view from `browser_state`, the block that describes open tabs, so that block must be the entire `content`:

```json
{
  "type": "tool_result",
  "tool_use_id": "toolu_01EgTXj1FjE2FCTt2zNFWLao",
  "toolset_name": "browser",
  "content": [
    {
      "type": "browser_state",
      "tabs": [
        { "tab_id": "tab-1", "title": "Documentation", "url": "https://example.com/docs" },
        { "tab_id": "tab-2", "title": "Pricing", "url": "https://example.com/pricing", "active": true }
      ],
      "state_changes": [{ "type": "tab_opened", "tab_id": "tab-2" }]
    }
  ]
}
```

The block passes each check:

1. The two `tab_id` values differ.
2. Exactly one entry of the non-empty `tabs` list has `active: true`.
3. The `tab_opened` change names `tab-2`, which is listed in `tabs`.
4. There is a single `tab_opened` and it matches the active tab, a requirement specific to `new_tab`.

Marking `tab-1` active instead would satisfy checks 1 to 3 and fail the fourth. A field that exceeds its limits would also get the request rejected.